**Handling an unknown `kid` from Claude Managed Agents**

A workload authorization grant, the JWT that Anthropic sends for a Claude Managed Agents agent, may reach your authorization server with a key ID in its `kid` header that is missing from your key set. Once `iss` matches a stored customer issuer, fetch the key set again from that issuer's `jwks_uri`. Refresh it at regular intervals as well. Both habits are needed because Anthropic rotates the signing keys. Access to this beta feature is by request.